**Q: When Claude Code Action "prepares" a pull request, what do I end up with?**

You get two things: commits and a link. Under the capability that the Claude Code Action documentation calls "Prepare Pull Requests", Claude creates commits on a branch and then links back to a prefilled PR creation page. That page is the GitHub form for opening a pull request, already filled in for the work Claude did. The code changes are therefore committed on the branch, and the link takes you to the place where the pull request for those commits gets created.